**Trying to read a secret back after saving it**

Once a secret has been stored for Claude Managed Agents (beta), a read brings back metadata and never the secret itself, since secrets are write-only. That holds for everyone allowed to read the store. Access follows the API workspace: a member with the developer role or above may create a store, view its metadata and attach it to a session. These workspace-scoped credential stores are called vaults.